For team features, the model is the collaboration feel of Figma; for managing complexity, it is the simplicity of GitHub Projects. Color draws on forest/nature palettes, interaction on the keyboard-first approach of Notion, the visual look on the clean, modern aesthetic of Linear, and function on the information density and workflows of JIRA. These six pairings are the design references named for Canopy, a project management application, in the Canopy build plan of riv2025-long-horizon-coding-agent-demo, Anthropic's archived repository for the AWS re:Invent 2025 demo.